An evaluation engineer has tested five models on her team's code-review task, each at a single setting for how hard the model works, and is about to declare a winner. A teammate asks whether that comparison is complete.

By Block's practice it is not. That setting is the effort level, with values such as low, medium, high and xhigh. Bradley Axen, Block's Head of AI Capabilities, said in an October 2026 Anthropic interview that he almost feels a model at xhigh effort is a different model than the same model at medium. He doesn't think of effort levels as a spectrum to walk along, and said Claude Fable 5 on low "might just be better than another model on xhigh." He treats models and effort levels as a bigger grid to optimize against. For every single use case Block benchmarks, it checks every effort level of every model.